The owner of a machine shop is a little embarrassed: his business software sits on an old server in the back office, and he doubts that any modern tool can work with it. The known-systems reference in the Claude for Manufacturing plugin treats his setup as ordinary. It says a large share of what runs in mid-market plants is on-prem, a decade old, and has a SQL database but no API at all.

In the reference's words, "That's not a failure case — it's the normal case". The access ladder, the `custom-connector` skill's numbered tiers for reaching a system, answers it at Tier 4 or Tier 7. Global Shop, JobBoss and E2 are rated 4 or 7 because they are typically on-prem SQL, and for these systems export is often the pragmatic answer.